Scheduled polling of the Compliance API Activity Feed stays clear of rate-limit 429s when total traffic remains under the shared limit of 600 requests per minute for the parent organization. The figure to budget is the aggregate, summed over every key, every linked organization and every worker running at once. For an early signal to throttle, monitor `anthropic-ratelimit-requests-remaining` on responses.